Identical results came from PIL LANCZOS, sips and other common resize algorithms when Anthropic tested them on screenshots for computer use. A coordinate grid drawn over the image yielded no reliable gains, and click accuracy did not rise when screenshots were cut into tiles or quadrants and sent separately. These findings come from internal evaluations, with the caveat that outcomes may differ by situation, and appear in "Best practices for computer and browser use with Claude" (May 13, 2026), which covers Claude Opus 4.7 and the 4.6 family.